**One default approval rule for a Bedrock agent's toolset**

Whether tool calls are auto-approved or wait for confirmation can be given a default for the `agent_toolset_20260401` toolset. The optional choices are `always_allow`, `always_ask` and `auto`. When a Managed Agents agent on Amazon Bedrock is defined through the Anthropic Terraform provider, they are nested under `tools.agent_toolset_20260401.default_config.permission_policy` in the `anthropic_beta_bedrock_agent` resource, as in this `tools` value:

```terraform
tools = [{
  agent_toolset_20260401 = {
    default_config = { permission_policy = { auto = {} } }
  }
}]
```